Aisha wrote a Node script that chats with Claude about recipe conversions. Claude answers her question, but the cleanup code placed after her loop never runs, and the script seems stuck.

She is using streaming input in the TypeScript Agent SDK, passing an async generator of user messages as the `prompt` of `query()`. One `for await` loop over `query()` covers the whole conversation and yields the messages of each response in order. A result message, which Claude sends at the end of each response, does not end the loop by itself. The loop finishes after the last response's result message, once the prompt generator has returned.

Her generator is still waiting for more input, so the loop stays open. The fix is to give the generator a way to `return`, such as a `closed` flag that her interface sets when the user leaves the chat.